**I copied a working server definition from my plugin's `.mcp.json` into `managedMcpServers`. The format is the same, isn't it?**

Not for this field. A plugin's `.mcp.json` file uses the field name `type`, and Claude Desktop on 3P doesn't read `type` in a `managedMcpServers` entry, the key through which administrators deploy MCP servers to users' devices. The managed entry has to use `transport`, which every entry other than a built-in server needs. When it's absent, the symptom is a missing server and a configuration error in the app. Write the entry this way:

```json
{
  "name": "ticketing",
  "transport": "http",
  "url": "https://tickets.example.corp/mcp"
}
```